`TitledSingleSelectEnumSchema` describes a pick-one field with labeled options in a Model Context Protocol (MCP) `elicitation/create` form, version 2026-07-28. In this complete example, `oneOf` lists three colors. Each has a hex code as its `const` value and a color name as its `title` label, and `default` is the value for red.

```json
{
  "type": "string",
  "title": "Color Selection",
  "description": "Choose your favorite color",
  "oneOf": [
    { "const": "#FF0000", "title": "Red" },
    { "const": "#00FF00", "title": "Green" },
    { "const": "#0000FF", "title": "Blue" }
  ],
  "default": "#FF0000"
}
```